**Q: Same address listed twice in my TRES contacts file. The first row wins, right?**

It's the other way around: the last occurrence is kept. The tres-import-contacts skill, from the TRES Finance plugin for Claude Code, deduplicates rows by blockchain address and keeps the final row for each one, on the reasoning that the user likely corrected it. The comparison is case-insensitive, so two spellings of an address that differ only in letter case count as the same address. The skill also tells Claude to warn you about duplicates, and they are listed in the report you get after the rows are filtered.